"Client-side" describes how the Claude API memory tool divides the work. Claude 4 and later models issue requests for file operations, such as a `view` of `/memories`, but they do not run those operations. The developer's application runs each one. Because of that split, the developer decides where the data is stored and how, using their own infrastructure, which might be files on disk, a database or cloud storage. Memory lives entirely in the application.